Answer and stay is the normal rule when a Claude Managed Agents agent is waiting for a tool confirmation or a custom tool result: the client supplies it and does not break out of the stream loop. With a self-hosted sandbox, verify before waiting. If no call is outstanding, the worker has failed its claimed work item and the client should surface that failure. Both cases look alike at first, a `session.status_idle` event with `stop_reason.type` set to `requires_action`.